**Values of `installationPreference`**

The `installationPreference` field, set in `.claude-plugin/plugin.json` for a plugin in the `org-plugins/` directory of Claude Desktop on 3P, accepts three values. The directory is the system-wide folder where administrators place organization plugins.

- `"available"` is the default, and users install the plugin themselves.
- `"auto_install"` installs the plugin automatically, and a user's uninstall is kept.
- `"required"` installs it automatically, hides **Uninstall**, and reinstalls a removed copy at the next sync (at launch or when a session starts).